**Raising an evaluation score from its starting point**

Measurable progress on a prompt shows up as an evaluation score that climbs above the baseline, the score your first prompt earned. To move it, you can make the prompt more specific, add requirements for output formatting, give the prompt structure, or implement multi-shot examples. Claude Academy's "Claude with Amazon Bedrock" course lists these as prompt engineering techniques, to be applied systematically, with the expectation that each one lifts the score.